**We want our plugin in both claude.ai and Claude Code. Do I need two repos, and how should I lay things out?**

One repository is enough. To roll out through both claude.ai organization settings and Claude Code managed settings on a Team or Enterprise plan, put the plugin in a Git repository and lay it out as a marketplace by adding this file, which lists the plugin:

```
.claude-plugin/marketplace.json
```

You then point both routes at that same repository. On claude.ai, you add it in **Organization settings > Plugins & skills** (or **Plugins**, if **Policy** is its own page). For Claude Code, you register it with `extraKnownMarketplaces` in managed settings. "Create a marketplace" in the Claude Code docs covers the file's format. Check the repository against the organization sync rules first, because they are stricter than Claude Code's.